PDF support rolled out in the Claude API in three steps during late 2024. On November 1, 2024, it was added for use with the new Claude Sonnet 3.5. On November 13, 2024, it was extended to all Claude Sonnet 3.5 models. On December 17, 2024, it became available without a beta header. The feature processes PDFs so that both the text and the visual content inside a document can be analyzed.